Provisioning both key types for Claude's Compliance API risks one value replacing the other if they share a variable, so each gets its own name. A Compliance Access Key goes where Anthropic's cURL examples expect to find their credential:

```bash
export ANTHROPIC_COMPLIANCE_ACCESS_KEY=sk-ant-api01-...
```

A Console Admin API key is stored separately:

```bash
export ANTHROPIC_ADMIN_KEY=sk-ant-admin01-...
```

For an Activity Feed request made with the Console key, replace `$ANTHROPIC_COMPLIANCE_ACCESS_KEY` in the example with `$ANTHROPIC_ADMIN_KEY`.